A product manager at a furniture retailer sketches a Zoom tool for store staff. They would tap a choice, fill in a few fields, type a shortcut and pick a colleague from a list. His engineer asks which API that requires.

All four items point to the Chatbot API, which sends messages as a bot. The Zoom Team Chat skill (`build-zoom-team-chat-app`), from the partner-built Zoom plugin in anthropics/knowledge-work-plugins, classes these as that API's interactive features and indexes an example for each:

- Button actions handle button clicks (`examples/button-actions.md`).
- Form submissions process form data (`examples/form-submissions.md`).
- Slash commands create custom commands (`examples/slash-commands.md`).
- Dropdown selects provide channel/member pickers (`examples/dropdown-selects.md`).

The grouping matters because the skill says the Chatbot API and the user-level Team Chat API are not interchangeable. The engineer should plan for Client Credentials (`client_credentials`) and the `/v2/im/chat/messages` endpoint family.